Amazon Bedrock and Amazon Bedrock (bedrock-runtime) are listed as two separate platforms for fine-grained tool streaming, and each one supports it. On either, the Messages API can stream a tool's input as Claude generates it, skipping server-side buffering and JSON validation, on all models. The client should guard its JSON parse, because fragments may add up to partial or invalid input.